**Q: To save time, can I just paste Claude a list of my answers to the delegation planning questions and have it produce the plan?**

Claude Academy's AI Fluency Framework Foundations course advises against that. In its Delegation exercise, you and Claude discuss the vision for a task, the pieces of work involved, and which pieces need human expertise, creativity or judgment. The course asks you to treat this as a real conversation with back-and-forth exchanges, rather than making statements or listing answers. The reason it gives is that each of you may notice something the other has missed: Claude may see a point you overlooked, and you may see one that Claude didn't.